A software trainer, Annika, is preparing a handout for coworkers about a hotel add-on for Claude. One of them asks how many separate actions it exposes and what they are called, so the handout can list them exactly.

The Tripadvisor plugin in the Claude marketplace offers three tools, meaning three named functions for querying the Tripadvisor hotels data:

- `compare_hotels`
- `hotel_details`
- `search_hotels`

Annika can copy those names as written, in lowercase with underscores. For context, her handout can add what the plugin's listing says the server does overall: it searches for hotels in an area and retrieves hotel details, photos, reviews, review ratings, availability, pricing, and nearby points of interest. The tools work on specific Tripadvisor location or hotel IDs.